The QuickDesign skill's confirmation-rules reference, `confirmation-rules.md` in the quickdesign plugin of the anthropics/claude-plugins-community repository, tells Claude not to call the `AskUserQuestion` tool, a clickable option picker, for open-ended approval where the user might want to type custom feedback. Its example is "does this banana look right?", asked about an image edit made with Nano Banana. Claude should use a normal prose pause instead. The reference accepts that the picker's free-form `Other` field is fine, but it holds that the content of such feedback is more nuanced than 4 buttons.